**Q: How do I check on or cancel an ultrareview in Claude Code? And if I cancel, do I keep whatever bugs it found so far?**

Run this in your Claude Code session:

```text
/tasks
```

The `/tasks` command lists running and completed reviews, lets you open the detail view for one, and lets you stop a review that is in progress. It covers ultrareviews, the research-preview cloud code reviews launched with `/code-review ultra`, which run as background tasks.

Stopping doesn't give you a partial result. Claude Code archives the review's cloud session and returns no partial findings, so let the review finish if you want its output.